**Q: We don't use MDM. Do I paste `artifactsSlidesEnabled` and the other artifact keys into Claude Desktop's JSON config under the same names?**

No. Those flat names are the MDM keys for plist or registry deployment. The JSON configuration for non-MDM users or Bootstrap nests the values under `artifacts`. Claude Desktop v7.37095.0 (2026-11-24) listed this shape for the four Beta artifact keys, with placeholders showing each type:

```json
{
  "artifacts": {
    "enabled": "<boolean>",
    "designSystemPlugins": ["<string>"],
    "design": {
      "enabled": "<boolean>"
    },
    "slides": {
      "enabled": "<boolean>"
    }
  }
}
```

Here `artifacts.enabled` corresponds to `artifactsEnabled`, and `artifacts.designSystemPlugins` to `artifactsDesignSystemPlugins`. Likewise, `artifacts.design.enabled` corresponds to `artifactsDesignEnabled`, and `artifacts.slides.enabled` to `artifactsSlidesEnabled`.